**Q: I assumed the playground diff viewer just drops the raw patch text onto the page. Is that how it renders?**

It doesn't. The playground skill's diff review template (playground plugin, anthropics/claude-plugins-official) parses diffs into a structured JavaScript array called `diffData`. Each element is a file object with a `file` path and `hunks`. Each hunk has a `header`, which is the `@@` line, and `lines`. Each line has a `type` (`context`, `deletion` or `addition`), `oldNum`, `newNum` and `content`. In the template's sample data, `newNum` is null for a deletion and `oldNum` is null for an addition:

```javascript
const diffData = [
  {
    file: "path/to/file.py",
    hunks: [
      {
        header: "@@ -41,13 +41,13 @@ function context",
        lines: [
          { type: "context", oldNum: 41, newNum: 41, content: "unchanged line" },
          { type: "deletion", oldNum: 42, newNum: null, content: "removed line" },
          { type: "addition", oldNum: null, newNum: 42, content: "added line" },
        ]
      }
    ]
  }
];
```